The database behind a museum tour guide app stores each chat message as plain text. Having obtained a summary of a visitor's long conversation from Claude, the developer wonders whether saving the summary's words is enough.

It isn't. On-demand compaction, a Claude API beta, returns an assistant message holding one `compaction` block: readable summary text plus a `signature`. The app must keep that block exactly as returned and put the returned message in place of the messages it sent for summarizing. Each later request carries exactly one such block, in first position, along with the `compact-2026-09-04` beta header.

In Python, where `summary` is the compaction response:

```python
history = [{"role": "assistant", "content": summary.content}]
history.append({"role": "user", "content": "Which gallery comes next?"})
response = client.beta.messages.create(
    model="claude-opus-5-6",
    max_tokens=2048,
    betas=["compact-2026-09-04"],
    messages=history,
)
```